**Project number or project ID for Google Cloud External Storage**

When an organization registers a Google Cloud Storage bucket as External Storage in the Claude API, the project holding the bucket is identified by its number. The project ID is the wrong value here. The number is sent as a string in `project_number`, alongside the bucket's name in `bucket_name` and its location in `region`. Together with `type: "gcp"`, those fields make up the `provider_config` for `POST /v1/organizations/external_storage`, a beta endpoint that needs `efs-2026-10-01` in `anthropic-beta`.

```json
{"provider_config": {"bucket_name": "acme-safety-retention", "project_number": "123456789012", "region": "us-east5", "type": "gcp"}}
```